**New to this. Once the Helm chart is upgraded, is the `v1alpha1` to `v1beta1` sandbox migration for self-hosted Claude Managed Agents on GKE done?**

No, the chart upgrade is only part of the third of six steps. Moving to the Agent Sandbox `v1beta1` API goes in this order:

1. Get GKE to serve both APIs.
2. Edit each environment's sandbox values file.
3. Switch each environment, which includes the `helm upgrade`.
4. Store every object as `v1beta1`.
5. Record `v1beta1` as the only stored version.
6. Update owner references.

After the sixth step, check the migration. Keep to the sequence, especially for steps 4 and 5: Kubernetes doesn't check that step 4 is finished, and an object that you missed can't be read or deleted after `v1alpha1` is gone.